**The Live sharing setting in Claude Data (beta)**

Live sharing is a Claude Data beta setting on Team and Enterprise plans, located under Data in Templates at Organization settings > Artifacts. It controls whether a dashboard can show results from the connection of the editor who shared it to people in the organization who don't have that connector. When Live sharing is off, people who open a dashboard are asked to connect the data source themselves.